Without a row of year labels such as FY2025E and FY2026E, someone reading a scenario block cannot match an assumption value to its year. That is why the year header row is mandatory in the layout that the dcf-model skill prescribes for discounted cash flow models. It sits between a merged title row, for example "BEAR CASE ASSUMPTIONS", and the data rows of assumption values, and all three parts appear in each of the Bear, Base and Bull blocks. The skill belongs to Anthropic's anthropics/financial-services repository on GitHub.